The `version` field of an Anthropic profile is a top-level string in `major.minor` format.

```json
"version": "1.0"
```

It appears in each of the two files that make up a profile for the Claude SDK and `ant` CLI: the config file at `<config_dir>/configs/<profile>.json` and the credentials file at `<config_dir>/credentials/<profile>.json`. The SDK writes the field automatically. A config authored by hand may omit it, in which case the SDK treats the file as the current version.